**zsh user here. I saved the `ant` completion script, hit Tab, and nothing happened. What step am I missing?**

Probably the reload. Setting up zsh completion for `ant`, Anthropic's Claude API command-line tool, takes two steps. First, generate the script and write it to a file named `_ant` in the directory given by `${fpath[1]}`:

```bash
ant @completion zsh > "${fpath[1]}/_ant"
```

Second, either restart your shell or run this in the current session:

```bash
autoload -U compinit && compinit
```

One of those two reload options is enough. If you already did the reload, compare your first command with the one above, including the underscore in `_ant`.